For a runbook step that opens Claude Code in a service's repository to work, each engineer's machine needs the `claude-cli://` handler registered, and the engineer needs to have run `claude` in a local clone or worktree beforehand. With that in place, the step is an ordinary Markdown link whose target is a Claude Code deep link:

```markdown
2. [Open Claude Code in the gateway repo](claude-cli://open?repo=acme/web-gateway&q=5xx%20rate%20is%20elevated%20on%20web-gateway.)
```

Here `acme/web-gateway` is a placeholder for the service's GitHub `owner/name` slug, and `q` holds the URL-encoded prompt.